# Decision guide: which command fits, as of Claude Code 2.1.290

Several commands were added or changed in the October 5, 2026 release, and each applies in a different place.

**You are in a Slack thread with Claude Tag (Claude in Slack) and want fast mode.** Mention Claude with `!fast`. The thread switches to fast mode and moves to Opus if that is needed. The label (fast) appears on replies until `!fast off` switches the thread back.

**A background session is busy and you want another model, effort level or name.** Send `/model`, `/effort` or `/rename` from `claude agents`. The release made these apply at once, with no confirmation step, where they had waited for the end of the turn.

**You want a review that covers tidiness and project conventions.** Run `/code-review` at medium effort. On models without tuned review settings, including Opus 5.5 and Sonnet 5.5, that level began reporting cleanup and CLAUDE.md conventions findings too.

**You want to set up Managed Agents.** Choose by what you have in hand:

| You have | Run | Result |
|---|---|---|
| A page describing a pattern | `/claude-api managed-agents-onboard <url>` | The pattern set up as `ant apply` files |
| A Console quickstart name, such as `deep-researcher` | `/claude-api managed-agents-onboard <quickstart-name>` | The template built with the `ant` CLI |